Only a few minutes into a job, a community theater's agent gives up. It had been told to write the whole season's lighting cue sheets in one go, and the turn ended with `tool_use_limit_reached_error`. The volunteer who maintains it doubts that hundreds of tool calls happened so quickly.

Self-hosted Claude Managed Agents uses this error for two different causes, and the message text tells them apart. One cause is the fixed limit of 500 consecutive tool-calling replies with no answer from a worker or client. The other is that replies ran out of room during a tool call, and then the message begins like this:

```text
This turn stopped because 5 model responses
```

The theater's message starts that way, so the 500-reply limit wasn't the cause. The volunteer sends a `user.message` to continue and asks for the work in smaller pieces, such as one show at a time.